**Q: The `cmek` entry on our customer's Claude API user profile flipped to `active`. Does that mean customer-managed encryption keys are now in use?**

Not necessarily. In `programs.efs.features`, the map of Enterprise Frontier Safeguards features, each feature's `status` records approval only. It is `active` when Anthropic has approved the entity that the profile represents to use the feature, and `inactive` otherwise:

```json
"features": {
  "cmek": {"status": "active"}
}
```

This value says that the entity may use customer-managed encryption keys. It does not mean that the feature is set up or switched on, which is a separate step. The same reading applies to `storage` and `data_retention_exemption`. To see these statuses, retrieve the profile with no user-profiles beta header.